An HR coordinator at a growing company has a script that should add an onboarding page for each new hire, filed beneath the team's existing onboarding page in the wiki.

Confluence Cloud creates a page with `POST /api/v2/pages`. The confluence-api skill's endpoint reference, in Anthropic's claude-tag-plugins repository, gives the body fields as `spaceId`, `status`, `title`, `parentId` and `body`. `status` is either `"current"` or `"draft"`, and `body` holds a `representation` and a `value`.

```json
{
  "spaceId": "98765",
  "status": "draft",
  "title": "Onboarding: Ana Ruiz",
  "parentId": "12345",
  "body": {"representation": "storage", "value": "<p>Welcome</p>"}
}
```

Two rules shape the script. `spaceId` and `parentId` are numeric strings, so the digits go inside quotation marks. A title must also be unique within its space, so the coordinator puts the hire's name in each title instead of reusing "Onboarding".